The web search tool on the Claude Platform was updated on May 18, 2026 to return richer SEC filing data. The improvement made it easier to ground financial work in primary sources with citations. Three kinds of workload were named as benefiting: financial research agents, earnings analysis, and due-diligence workflows.